An Enterprise plan organization that wants Claude to choose the model and effort level for each chat can use the model router, which is in beta. Access depends on where members work: the new unified Claude experience offers it, while Claude Code and the separate chat and Cowork products do not. Configuration matters too. Zero data retention, a HIPAA-ready configuration, and customer-managed encryption keys are among the setups under which an organization doesn't get the router.